On the train, a copywriter named Elin opened Claude for Android and found "Not available in this app" where her work chat should have been. She tried her phone's browser and got "Not available in a mobile browser" in place of Claude.

Her employer had turned on a block through the Mobile app restriction setting, which Team and Enterprise plans offer for controlling mobile use of work accounts. Those two messages are what blocked users see, though Claude Duet may show different wording.

Elin is still signed in. From the blocked screen she can log out or switch to another organization if she has one, and her personal account remains usable. Her work account still functions in Claude Desktop and in a computer's browser.

She had no warning because users aren't notified ahead of time. Admins should tell people before turning on a restriction.